An insurance analyst's team keeps a folder that mixes text notes, scanned photos, PDF reports and Jupyter notebooks. The developer building their assistant on the TypeScript Agent SDK has started writing a separate loader for each format.

The built-in `Read` tool already covers them: it reads files from the local filesystem, including text, images, PDFs and Jupyter notebooks. Its input type, `FileReadInput`, requires only `file_path`. The optional fields are the numbers `offset` and `limit`, the string `pages`, and the boolean `allow_large`, which needs Agent SDK v0.3.296 or later.

`pages` selects a page range in a PDF. A call for the first five pages of a report has this input:

```json
{
  "file_path": "/data/reports/claims.pdf",
  "pages": "1-5"
}
```

The range is written as a string, `"1-5"`, and not as a number or an array.